**What 4001 and 4002 mean for an OpenShell rule's usage**

The numbers 4001 and 4002 identify OCSF Network Activity and HTTP Activity records. When such a record is an allowed decision, it adds to the usage of the rule given in its `firewall_rule.name` field. That is how the openshell-policy reference in anthropics/claude-quickstarts measures how much each network rule of an NVIDIA OpenShell sandbox was used. A line without a rule name contributes nothing. This affects rules lacking `protocol: rest`, whose request line is unnamed and dropped, so their named connection line is the one that counts.